An Environment in Claude Managed Agents is the resource at `/v1/environments`. It is a template: it defines the configuration used when containers are provisioned. A container is the isolated compute instance where the agent's tools execute, so the environment is the description and the container is the instance made from it. Sessions reference an environment alongside their agent.